**Code review: a restructured Claude prompt, tested once**

**Change under review.** The author rewrote a summarization prompt for Claude. The old version was a single line:

```
Summarize this customer review in one sentence: {review}
```

The new version wraps the input in XML tags:

```
Summarize the customer review below in one sentence.

<review>
{review}
</review>
```

The author's note reads: "Ran it once on a review I wrote myself. Looks good enough to ship."

**Comment 1: the technique.** Structuring a prompt with XML tags is a recognized prompt engineering technique for Claude, as is multishot prompting. I have no objection to the approach itself.

**Comment 2: the testing.** One test followed by "good enough" carries a significant risk that the prompt breaks in production once users supply unexpected inputs. Checking a prompt once or twice on our own inputs is a trap that engineers fall into naturally. We can't predict all the ways people will interact with this prompt, and a version that seems perfect on one hand-written review might fail completely against real usage patterns.

**Comment 3: what I am asking for.** Please put both versions through prompt evaluation, meaning automated tests that measure a prompt's effectiveness. It lets us do three things that the single run did not:

- test the prompt against expected answers
- compare the old and new versions of the same prompt
- review the outputs for errors

**Status.** Changes requested, pending evaluation results for both versions.